A browser request that hangs in a pending state for a long time, and a backend that finally comes back with a timeout or an empty upstream reply, are the symptoms of a request-shape mismatch in Zoom Scribe's synchronous fast mode. Two shapes are in circulation: JSON carrying a `file` URL in the docs, and a proxied multipart upload forwarded as `FormData` in the official quickstart. The mismatch is described in "Common Drift and Breaks", the Scribe troubleshooting guide of the partner-built Zoom plugin in anthropics/knowledge-work-plugins.